After a merger, a parcel-locker company is moving its keys from AWS KMS to Azure Key Vault. The developer of its support-reply drafter wants to point the existing Claude workspace at the new key and drop the old one.

Claude Platform doesn't allow that. Attaching a customer-managed key (the customer-held key that Anthropic uses to encrypt the data) is permanent: it can't be detached or swapped for a different key. The workspace also can't switch to **Legacy ZDR**. To use the Azure key, the developer creates a new workspace, has an Organization Admin attach the new key there, and moves the traffic over.

Routine rotation is a different matter. Rotating the key material within the same key is supported and needs no change in the Claude Console. The old AWS key needs care during cleanup, since deleting it can't be undone.